Amara maintains a booking system where a ten-line change recently broke reservations that crossed midnight. The diff looked harmless; the trouble lay in how it interacted with nearby code. She wants a reviewer that considers context and shows her which problems matter most.

Code Review, the Claude Ship agent that finds problems in GitHub pull requests, fits. It reads a change alongside the surrounding code and looks for issues such as logic errors, security vulnerabilities, and broken edge cases. Its findings appear as inline comments on the affected lines, ranked by severity, so Amara can begin with the most serious one.

Code Review is generally available on Team and Enterprise plans. Someone with an Owner role or the Claude Ship Admin permission sets it up at **Organization settings > Claude Ship**. Because it uses AI, it may miss issues.